The `mcp_servers` parameter of the Claude API's MCP connector (beta flag `mcp-client-2025-11-20`) is an array of connection definitions for remote MCP servers, the servers that host the tools Claude will call. Each definition carries a `type` of `"url"`, the server `url`, a `name`, and optionally an `authorization_token`. The parameter is never sufficient alone: `tools` is required with it and must hold an `mcp_toolset` entry that refers to the server by name.

```python
mcp_servers=[{"type": "url", "url": "<server URL>", "name": "<server-name>", "authorization_token": "<optional>"}],
tools=[{"type": "mcp_toolset", "mcp_server_name": "<server-name>"}],
```